**I track input tokens and context window use separately for a long-running agent. Where does async tool overhead land?**

The Claude API adds text in two places, and they're counted differently.

Text added to results: running results (`"status": "running"`) and late results (sent afterward for the same call) each get short text from the API, and it counts toward input tokens. A late result also gains one or two tokens for every line of your output, so 50 lines add 50 to 100 tokens from that part alone.

Text added to the system prompt: when the wait tool is in `tools`, the API might add a short paragraph there. It doesn't count toward input tokens, yet it takes up some of the context window. Allow for it in your context estimate only.